**How can I tell which model answered me in Slack? Also, a coworker mentioned a Configure link that I can't find.**

Look at the footer beneath the reply. Every reply from Claude Tag (Claude working in your Slack workspace) has one, and it names the model that handled the request. Admins set the default model for each channel, and you can choose a different model yourself.

The **Configure** link sits in the same footer, and opening it lets you tailor how Claude works in that channel. It appears on replies in channels, with one exception: org-shared channels don't show it. Replies in DMs don't have it either, so you are likely looking at a DM or an org-shared channel.